Some callers hold a media file and send it to a developer's backend, which then passes it on as a multipart request. Others have media that is already accessible by URL, so the backend submits a JSON body instead, known as the JSON URL form. For either case, the scribe skill of the Zoom plugin, in Anthropic's knowledge-work-plugins repository, advises using the backend proxy pattern shown in its Fast Mode Node Example for synchronous transcription with Zoom Scribe.